Activity recording can begin in more organizations than the one for which you accepted the Enterprise Frontier Safeguards terms (EFS, beta, Claude Platform). Every other eligible organization linked to the same Verification Portal profile at portal.anthropic.com is affected along with it, and one linked later can be too. The feature that gets switched on and does this recording is the Compliance API.